A Claude Code slash command shipped through a marketplace has to work across environments and serve users unknown to its author. Five one-word principles describe how to design for that: Universal, Self-contained, Graceful, Forgiving and Helpful. The command-development skill of the plugin-dev plugin groups these five under the heading Distribution Design in its marketplace guidance, the file `marketplace-considerations.md`.